Anthropic's guide "The AI investment firm" says that Claude treats questionnaire items about a firm's own AI governance the same way it treats other due-diligence questions. That means drafting from approved language and prior responses, citing a source for each answer, and routing any question without an approved answer to subject-matter experts. The point appears in the guide's investor relations use case on the governed answer bank.